# Review comments on a team's draft Claude Tag guide

A teammate drafted Slack guidelines for Claude Tag, the product that lets people tag `@Claude` for work in channels. Four lines need correcting.

> "Claude can post in any channel you name."

Too broad. The target has to be a public channel in the same Slack workspace. Slack Connect channels and channels shared across workspaces are off limits regardless of where you ask. A channel with guests accepts posts only if the **How should Claude work in channels with guests** setting covering it is **Full access**.

> "Claude joins the target channel by itself."

Membership is required, and it comes about in two ways. For requests made in a channel, someone sends `/invite @Claude` from inside the target. For requests made in a DM, approving the post is what adds Claude.

> "Cross-posts don't show who requested them."

They always do. Each message Claude posts outside the conversation it was asked in has an attribution line beneath it. A thread request yields "Sent by Claude in #team-eng on behalf of @jordan", linking to the thread and naming whoever last addressed Claude there. A DM request yields "Sent by Claude, approved by @jordan", naming the approver.

> "Once Claude follows a channel, it responds there indefinitely."

Both halves are wrong. After `@Claude follow #incidents and tell me here if anything mentions billing`, Claude reads that public channel, which it must belong to, and acts only where you asked. The follow ends on request, or after 7 days without a new message in the thread it was set up from. Messages also don't arrive while the asking conversation includes guests or is shared with another organization.